During a code review of a ferry-timetable assistant, a new teammate spots the string `files-api-2025-04-14` attached to every upload request and asks whether it is still doing anything useful.

That string is the beta header that older code sent to reach Claude Platform's Files API, the feature that stores a file once so that Messages API requests can cite it by `file_id`. The Files API is now out of beta. Current TypeScript code leaves the header off entirely and calls `client.files`, for example `client.files.upload`, on SDK 0.119.0 or later.

One response field differs between the two styles, so the cleanup should check any code that reads it. With `files-api-2025-04-14`, a file's `expires_at` comes back only when an expiry was set. Without a beta header, `expires_at` is `null` for a file that never expires.